**Q: I'm writing one token-fetching helper for all our Azure hosts ahead of the Claude API token exchange. IMDS is available everywhere in Azure, right?**

It isn't. App Service, Functions and Container Apps cannot reach the Azure Instance Metadata Service (IMDS), so your helper needs two branches for requesting a managed identity's Microsoft Entra token:

| | VMs, VM Scale Sets | App Service, Functions, Container Apps |
| --- | --- | --- |
| URL | `http://169.254.169.254/metadata/identity/oauth2/token` (IMDS) | Value of the `IDENTITY_ENDPOINT` environment variable |
| Header | `Metadata: true` | `X-IDENTITY-HEADER` set to the value of `IDENTITY_HEADER` |
| Version | `api-version=2018-02-01` | `api-version=2019-08-01` |

The URL, the header and the API version all change between the two groups. The endpoint is exposed once a managed identity is attached to the resource.